**Q: I'm new to Claude Platform on AWS and setting it up as the provider for Claude Desktop on 3P. What does our firewall team need from me?**

Start with `aws-external-anthropic.<region>.api.aws`, which Claude Desktop on third-party (3P) uses for model inference and the model list on Claude Platform on AWS.

Four more hosts apply only when devices use AWS sign-in or AWS profiles:

* `sts.amazonaws.com` and `sts.<region>.amazonaws.com`, for temporary AWS credentials
* `oidc.<sso-region>.amazonaws.com` and `portal.sso.<sso-region>.amazonaws.com`, for IAM Identity Center sign-in

`<sso-region>` is the region where IAM Identity Center is turned on, which can differ from the workspace's region, so confirm both values. For IAM Identity Center sign-in, the browser also needs to reach your AWS access portal and any external identity provider that IAM Identity Center uses.